**Claude for Outlook in cross-app work**

Claude for Outlook is one of the four Claude for M365 add-ins, alongside those for Excel, PowerPoint, and Word, that Claude coordinates when working across Microsoft 365 apps. During such a task, Claude's Outlook access is limited to the email or event that is currently open. It can read from and write to that item only. Working across apps requires a paid Claude plan (Pro, Max, Team, or Enterprise) and signing in with a Claude account directly.